"What do I actually get if I install this?" asks Priyanka, a freelance community manager who handles a Telegram bot for a client and is comparing tools that work with Claude.

For MakeBox Telegram Bot MCP, a Claude marketplace plugin from MakeBox AI, the answer is three components. The first, Makebox Telegram, connects to tg.makebox.ai, which is also where users begin by setting up their bot and plan. The second, `telegram-bot-publishing`, sets up and manages a Telegram bot through MakeBox and publishes only after owner approval. The third, `telegram-publishing-specialist`, assists with authorized Telegram bot content and reviews drafts and destinations before an owner-approved publication. In her comparison notes, Priyanka can record one connection to tg.makebox.ai and two components concerned with publishing.